The commit-push-pr command in the anthropics/claude-code repository ends its task list with a rule about how Claude responds. After the branch, commit, push and pull request steps, item 5 of this Claude Code command reads: "You have the capability to call multiple tools in a single response. You MUST do all of the above in a single message. Do not use any other tools or do anything else. Do not send any other text or messages besides these tool calls."